**Can someone paste a curl command for listing workspaces on the Claude API? I just want something to start from.**

Here is the documented example for List Workspaces, which belongs to the Claude API's beta organization API:

```bash
curl https://api.anthropic.com/v1/organizations/workspaces \
    -H 'anthropic-version: 2026-10-21' \
    -H "Authorization: Bearer $ANTHROPIC_API_KEY"
```

It makes a GET request to `api.anthropic.com`, sets `anthropic-version` to `2026-10-21`, and passes the key stored in the `ANTHROPIC_API_KEY` environment variable as a bearer token in the `Authorization` header. With no query parameters, the defaults apply: 20 items per page, no archived Workspaces, and no default Workspace. Claude Platform on AWS and Google Cloud (Anthropic managed) use different URLs and credentials.